"Build AI agents using Claude in Microsoft Foundry" was a hands-on workshop held in San Francisco as a session of Code with Claude. Participants provisioned Claude in Microsoft Foundry, then used Claude Code to connect it to a real MCP server, and built a working agent. The session description promised attendees that they would "leave with running code and a cupcake to prove it."